**Q: Our repo configures a custom diff driver and a `textconv` filter so certain files diff nicely. In a Claude Code cloud session's diff view they look unprocessed. Did I misconfigure something?**

That behavior is expected and doesn't point to a mistake in your setup. Claude Code computes the diffs in a cloud session's diff view from raw git blob content, meaning the file contents as git stores them.

Diff drivers and `textconv` filters configured in the repository don't apply to those diffs. Files that rely on such a driver or filter to be compared in a converted form are compared as stored instead, so the diff view can look different from a diff that does apply your configuration.